"Eligible (restrictions apply to Covered Models)" is the zero data retention status of Claude's feature for keeping files between conversations. Zero data retention is abbreviated ZDR. The status has two parts: the feature is ZDR eligible, and that eligibility is restricted for Covered Models. The feature in question is the memory tool, used through the Messages API at `/v1/messages` with the `memory` tool.